The Tunnels API of the Claude API, whose endpoints sit under `/v1/tunnels`, supersedes the Admin API endpoints at `/v1/organizations/tunnels`. Those Admin API endpoints remain available during a migration window. The Tunnels API itself is in research preview: it requires the `anthropic-beta: mcp-tunnels-2026-06-22` header and may change without a deprecation period. One of its endpoints is `POST /v1/tunnels/{tunnel_id}/rotate_token`, which rotates a tunnel's connector token.